`client.beta.files.download` fetches a Claude Managed Agents session output file by its ID in the Python SDK. The object it returns has a `write_to_file` method, which saves the content to the local path you pass. In the example, `f` is an entry from the session's file listing and `out_dir` is an existing local directory.

```python
import os

file_content = client.beta.files.download(f.id)
out_path = os.path.join(out_dir, f.id)
file_content.write_to_file(out_path)
```